Data residency, in a Claude Console organization, sets where inference runs and where data is stored. Both of those are matters of location. Duration is a different subject, called data retention: how long Anthropic keeps data, which includes zero data retention. A Claude Console organization is the kind used for building with the Claude API.